**Traffic on our Claude API app has tripled, and I always believed one request cap applied to everybody. How do bigger companies get more throughput?**

There is no single cap for all accounts. On the Claude API, rate limits, which govern how many requests you can make, are set by your usage tier. The three standard tiers are:

- **Start:** entry-level limits for people getting started.
- **Build:** increased limits for applications that are growing.
- **Scale:** the highest standard limits, meant for production workloads.

An app in your position is the case the Build tier is described for, and Scale sits above it. If a workload needs more than Scale provides, the standard tiers have nothing higher, so the next step is to contact Anthropic's sales team at claude.com/contact-sales.